A candle maker adds her online store's sales to her card processor's settlements and gets a total that seems about twice what she earned.

The report-builder skill in Anthropic's small-business plugin warns of this double-count risk: a Shopify order settled through Stripe appears in both systems. Adding the two counts the same sale twice.

The skill gives Claude three instructions for such a report:

1. Pick one system as the revenue source for that report.
2. State the choice in the summary.
3. Use the other system only for fees and timing.

If the candle maker's report takes Shopify as its revenue source, the summary says so, and Stripe contributes only fees and timing. Stripe's settlements are not added to the revenue line.